If an application moves from `claude-sonnet-4-6` to `claude-opus-5-6`, does it keep the ability to process PDF files? It does, since both models are on the supported list and PDF processing is available on every active Claude model. A team can therefore pick among active models without checking each one for this capability. The capability is named PDF support on Claude Platform, and its status is stable.